**After a `thread_not_found` 404, is my async tool's output lost, or can I still get it to Claude?**

You can still deliver it. Take your application's own copy of the conversation and replay it in a new create request, the Messages API request that starts a message thread, with the result included. This works because a create request accepts every result that a request without `thread` accepts. The new thread isn't a permanent cure, however. It can expire like the first one, and on some threads each request carrying a later result returns `thread_not_found` again, so the recovery may repeat. When most of your late results would outlive their thread, send the conversation without `thread` instead.